**The `match` object in a federation rule response**

`match` holds a federation rule's match conditions in the `FederationRule` object returned by the Claude API's Update Federation Rule endpoint. In the example 200 response it contains four fields: `audience`, `condition` and `subject_prefix` are strings, and `claims` maps names to strings. All populated matcher fields must pass. Sending `match` in an update replaces the whole object.

```json
"match": {
  "audience": "audience",
  "claims": {
    "foo": "string"
  },
  "condition": "condition",
  "subject_prefix": "subject_prefix"
}
```